An IT help desk technician is walking a colleague through browser storage on claude.ai and finds three entries with "session" in their names. The colleague asks which of them relate to signing in and how long each lasts.

All three are Anthropic's authentication cookies, and they are first-party, meaning Anthropic sets them itself:

- `sessionKey` has a lifespan of 1 month.
- `sessionKeyV2` has a lifespan of 1 hour.
- `activitySessionId` has a lifespan of 12 hours.

They are set on anthropic.com, claude.ai and console.anthropic.com. Anthropic classes them as Necessary cookies, the category that provides basic functionality of its Services, so they cannot be refused. The technician can tell the colleague that these entries serve authentication and are separate from Anthropic's Analytics and Marketing cookies, which are not necessary to deliver the Services.